**Q: Last time I looked, Claude Code's OpenTelemetry traces didn't include what MCP tools or web searches returned. Still true?**

That changed with Claude Code 2.1.283 (September 25, 2026). The release added the outputs of MCP tools, WebFetch and WebSearch to the `tool.output` OpenTelemetry span event. MCP tools are the tools that connected MCP servers provide, and WebFetch and WebSearch are Claude Code's web tools.

One condition applies: these outputs are added to the event when the environment variable `OTEL_LOG_TOOL_CONTENT=1` is set.

```bash
OTEL_LOG_TOOL_CONTENT=1 claude
```

With the variable set on 2.1.283 or later, look at the `tool.output` span event to find what those three kinds of tools returned.